**Q: My Claude monthly recap has cards labeled Delegation, Description and so on. What are those, and why doesn't my friend's recap have them?**

Your recap was saved in the older layout, which shows cards under four AI fluency skills until you regenerate the recap. You see up to four cards on the web and Claude Desktop, and up to three on iOS and Android. The skills are:

- **Delegation**: what to hand off, and what to keep
- **Description**: the context you give Claude
- **Discernment**: weighing what comes back
- **Diligence**: how you represent AI use in your work

Each card pairs an observation from your own conversations with a concrete next step, such as creating a skill or a project. Recaps appear on Free, Pro, Max, and Ultra plans when memory is on.